**My team lead asked me how ready our codebase is for quantum computers, and I'm new to this. A colleague said pqc-scan in the Qrp plugin is meant for that kind of question and will also tell me what it missed. Is that accurate?**

Your colleague's account matches the Qrp listing in the Claude marketplace. There, pqc-scan is described as inventorying the cryptography in a codebase that a quantum computer would break, and as reporting what the scan could not read, so the unread parts are stated alongside the findings. The listing says to use it when asked about post-quantum readiness, cryptographic inventory or a CBOM, the document in which Qrp carries its verifiable coverage and its own limits.